An HVAC contractor had his posting calendar drawn up weeks ago, got busy with service calls, and only now approves it. When the posts are queued, one is refused, and he can't see why.

The social-content-engine skill in Anthropic's small-business plugin explains the cause. Each post staged in HubSpot carries a `scheduledAt` value, the time it is meant to go out. According to the skill, HubSpot rejects posts whose `scheduledAt` is in the past with a validation error. This can happen when the content calendar was built on an earlier date and the owner stages it only after some dates have passed.

In the skill's example, the calendar is built on April 1st, the owner approves on May 15th, and staging a post for "April 30th 10:00 AM" without checking returns 400.